**Q: Is MCP deprecation one-way? And if a feature comes back and gets deprecated again, does the earlier time count?**

Deprecation can be reversed, and the earlier time does not carry over. Under SEP-2596 (created 2026-04-17), a Deprecated Model Context Protocol feature MAY return to Active through a new SEP that supersedes the deprecation SEP and documents how circumstances changed. Restoration goes through the same approval path as deprecation.

If the restored feature is deprecated a second time, the clock restarts. The minimum deprecation window, which is the number of months (at least twelve) that a feature must stay Deprecated before it is eligible for removal, is measured afresh from the revision in which the new deprecation takes effect. SEP-2596 is a Final historical record; the current specification and changelog are authoritative.